**`client_secret_basic` and `client_secret_post`**

`client_secret_basic` and `client_secret_post` are nested blocks of `auth.mcp_oauth.refresh.token_endpoint_auth` in the Anthropic Terraform provider's `anthropic_beta_vault_credential` resource. The first sends the OAuth client secret to `token_endpoint`, the URL used to refresh the access token, with HTTP Basic authentication. The second sends it in the POST body. Each takes the secret in `client_secret_wo`, a sensitive, write-only string that Terraform never stores, so a new value is sent in place by changing `client_secret_wo_version`.

```terraform
token_endpoint_auth = {
  client_secret_basic = {
    client_secret_wo         = "example_client_secret"
    client_secret_wo_version = 1
  }
}
```